**Q: How do I stop an MCP sampling tool loop from running forever?**

Cap it on the server. In Model Context Protocol sampling with tools, the server executes the LLM's tool calls, sends a new `sampling/createMessage` request with the results, and repeats while the LLM keeps asking for more. A server might set a maximum number of iterations. On the last one it can, for example, set the mode of `toolChoice` to `"none"` in the request params to force a final result:

```json
"toolChoice": { "mode": "none" }
```

An earlier request can use `{ "mode": "auto" }` or leave `toolChoice` out, since the field is optional. This applies to protocol version `2026-07-28`, which deprecates sampling: new implementations SHOULD NOT adopt the feature.